Waiting hours to learn whether a prompt change helped a Claude app makes repeated experiments impractical. Running cases in parallel brings a complete pass down to minutes. Parallelism should not be unlimited, though: the runner caps simultaneous requests at roughly the account's rate limit. A Python runner can enforce that cap with something like `asyncio.Semaphore`.